What happens to a Claude Code session's matching outbound requests is decided by an agent proxy rule, and the Compliance API feed (GET `/v1/compliance/activities`) logs a rule's creation, update and deletion. An update overwrites the whole of the rule's matching and its action, so the host name patterns in the event are the full list now in effect for that rule. This change is recorded as `ccr_agent_proxy_rule_updated`. A new rule is recorded as `ccr_agent_proxy_rule_created`, and a removed one as `ccr_agent_proxy_rule_deleted`.